**Q: As an engineering manager, what payoff should I expect from being deliberate about coding agents instead of letting adoption just happen?**

Anthropic's 2026 State of AI Agents Report argues that organizations embracing AI coding agents strategically are getting three things: faster delivery timelines, optimized engineering resources, and developers freed to focus on higher-value architectural and problem-solving work. It also points to the split between organizations that trust agents to lead development and those that use agents to assist. In the report, 42% of organizations trusted agents to lead, with humans reviewing code and setting strategy. The report reads that split as significant upside for organizations that invest early in building expertise and establishing best practices.